Which Claude Platform events end up in a signed record that can only grow? The answer is the Access Transparency events, meaning `anthropic_access` and `cmek_preserve`. Timing matters as well as type: the guarantee of being appended covers each such event recorded for the organization once the record has been created. That record is the organization's transparency log, a beta part of Access Transparency available through the Compliance API.